On an EKS cluster, Tomasz reuses his working settings file to add sandboxes for a second team, and Helm stops on an object that his first release already owns.

That object is the RuntimeClass, the cluster-wide entry for gVisor that Claude Managed Agents sandboxes run under. With `platform: eks`, the first `cma-sandboxes` Helm release creates it and keeps creating it. The settings file that the releases share leaves `runtimeClass.create` out, and every later release turns creation off on its own command line:

```sh
helm install cma-second oci://us-docker.pkg.dev/anthropic-public-registry/sandboxes/charts/cma-sandboxes --version <version> --namespace cma-second -f cma-values.yaml --set runtimeClass.create=false --wait
```

Tomasz passes `--set runtimeClass.create=false` again on every `helm upgrade` of `cma-second`. The flag does not belong in the shared file as `runtimeClass.create: false`, because the first release's next upgrade would then remove the RuntimeClass.